**Forum thread: "How do I find the beta type names for Claude in C# without guessing?"**

*Question.* I'm using the Anthropic C# SDK for the Claude API and need the advisor tool, a task budget and the settings for clearing tool uses. Should I write a reflection script to dump the assembly?

*Accepted answer.* Skip the script. A `dotnet run` probe has a slow first compile, many environments push it to the background, and you end up polling. These are the names, and all three features are beta, so they go through `client.Beta.Messages.*` with `Anthropic.Models.Beta.Messages` imported:

- The advisor tool is `BetaAdvisorTool20260301`.
- A task budget is a `BetaOutputConfig` with `TaskBudget = new BetaTokenTaskBudget { ... }`.
- Clearing tool uses is the context editing type `BetaClearToolUses20250919Edit`.

The edit has three settings, none of them required, and each takes a different type:

```csharp
new BetaClearToolUses20250919Edit
{
    Trigger = new BetaInputTokensTrigger(30000),
    Keep = new BetaToolUsesKeep(3),
    ClearAtLeast = new BetaInputTokensClearAtLeast(5000)
}
```

The numbers are example values.

*Follow-up.* I still don't know which members `BetaTokenTaskBudget` has.

*Reply.* Search the package in your NuGet cache. It returns quickly and is sufficient for locating class and property names:

```
strings ~/.nuget/packages/anthropic/*/lib/*/Anthropic.dll | grep -i budget
```

Put the likeliest name into `Program.cs` and build. If it is wrong, the compiler reports `error CS1061: 'X' does not contain a definition for 'Y'`, where `X` is the type and `Y` is the member you wrote. That message arrives in a few seconds, which beats any reflection probe.